A developer at a real-estate listings site generates property descriptions with Claude Platform on AWS. He goes looking for a special AWS-only dashboard to inspect usage, and when he lands on the familiar Anthropic site, he worries that he is viewing the wrong organization.

He is in the right place. Claude Platform on AWS uses the standard Claude Console at platform.claude.com. What matters is the route in: when he signs in from the AWS Console, the Claude Console scopes itself to his Claude Platform on AWS organization.

To confirm, he checks the bottom-left of the sidebar for the indicator reading **Account managed by AWS**. From there the Console offers usage analytics, cost breakdowns, rate limit visibility, workspace management, and pages for files, Agent Skills, batch jobs, and Claude Managed Agents resources.